A developer at a game studio has two Anthropic organizations, one for experiments and one for the live in-game dialogue service. She wants to try the production bucket from the experiments organization first and move it over afterward.

That trial can't be undone. In Enterprise Frontier Safeguards (EFS, beta), customer-owned storage puts a workspace's Sealed Safety Data in your own Google Cloud Storage bucket. Once a workspace is saved or created in the Claude Console with the bucket selected, or once the first Admin API attach request succeeds, two things hold. The storage destination, which the API calls External Storage, can't be deleted. No other Anthropic organization can use that bucket for customer-owned storage.

Before selecting the bucket, she should check that the Console is in the live organization. Before an API attach, she should check that the key or token belongs to it.